Devon once connected Claude Tag to github.com at a previous job by installing Anthropic's app. His new employer, a manufacturer, runs its own publicly reachable GitHub instance, and he is looking for that same app to install there.

GitHub Enterprise Server (GHES) takes a different route. Rather than installing Anthropic's Claude GitHub App, Devon creates a GitHub App on the company's own GHES instance and registers it. Claude Tag and Claude Code share this setup, so the steps for creating and registering the app are in the Claude Code GitHub Enterprise Server guide. Two conditions matter along the way. The instance has to be reachable from the public internet, and registering the host with a Claude organization isn't fully self-serve, so Devon may need his account team if the guide doesn't complete the job.